`rna_markers` is the dictionary of marker genes in the cell type annotation step of the totalVI reference, part of the scvi-tools skill in Anthropic's Bio-Research plugin. It maps five cell types to genes. Since CITE-seq measures surface proteins as well as RNA, the reference annotates with both RNA and protein markers, and this dictionary is the RNA half.

```python
rna_markers = {
    'T cells': ['CD3D', 'CD3E'],
    'CD4 T': ['CD4'],
    'CD8 T': ['CD8A', 'CD8B'],
    'B cells': ['CD19', 'MS4A1'],
    'Monocytes': ['CD14', 'LYZ']
}
```